For months, the platform team at a large airline has paid for its crew-briefing summarizer on a manager's corporate card, filing an expense report each time the Claude API account needs funds. Accounts payable would prefer to receive a bill, as it does from other suppliers.

Enterprise customers of the Claude API can arrange invoicing and other payment methods, whereas standard accounts pay with major credit cards managed on the Claude Console's Billing page, `platform.claude.com/spending/billing`. All payments are in USD, and billing is based on actual monthly usage. The team can also discuss enterprise pricing options, which cover custom rate limits, volume discounts, dedicated support, and custom terms, by emailing sales@anthropic.com. Volume discounts might be available for high-volume users and are negotiated case by case.